`ant` is Anthropic's official command-line tool for the Claude API. It serves both shell scripting and interactive use, and it offers typed flags and response transforms. Releases of the `ant` CLI come from the `github.com/anthropics/anthropic-cli` repository, where the latest version is `2.24.0`. With `ant`, the user calls the Claude API directly, sending each request and handling each response.